# Design note: model defaults and switch controls in Claude Code for Enterprise admins

On an Enterprise plan, a model choice in Claude Code can be stored on the user's account as well as in user settings. With Claude Code v2.1.280 or later, a user who is logged in with a claude.ai account and saves a default with `/model` also has that choice recorded on the account. Picking Default or `opusplan` (the mode that uses `opus` in plan mode and `sonnet` for execution) leaves the recorded choice as it was.

The recorded model matters when the admin has not set an organization default model. In that situation the picker's Default option can resolve to the recorded model, and the Default row then displays that model's name. If model restrictions exclude the recorded model, or the account doesn't have access to it, Default resolves as though nothing had been recorded.

Switches themselves can be governed with PreModelSwitch hooks, which a user or the organization configures. They run ahead of a requested switch and can block it or ask for confirmation. Admins who ship such hooks in a managed plugin should plan for one gap: if the plugin or its hooks fail to load, its hooks don't run, and a switch they would have blocked can go ahead. Other loaded PreModelSwitch hooks are unaffected and can still block it.

Users can diagnose a load failure in the **Errors** tab of `/plugin`. When that tab is empty, the next step is a fresh `claude --debug` session, a model switch and a read through the debug log. After the fix arrives, `/reload-plugins` starts the plugin's hooks in the session.